**The `FileMetadata` object**

`FileMetadata` is the object that the Claude API returns from Get File Metadata, `GET /v1/files/{file_id}`. It describes the file named in the path. The example response with HTTP status 200 has eight fields: `id`, `created_at`, `filename`, `mime_type`, `size_bytes`, `type`, `downloadable` and `expires_at`. This list reflects what that example response contains.